An online bookshop's Python endpoint starts its catalogue-cleanup agent's worker on any POST it receives. The developer wants it to act only on verified notifications that a run has begun.

For Claude Managed Agents, the Python SDK's `client.beta.webhooks.unwrap()` verifies and parses a webhook delivery. The `anthropic.AsyncAnthropic` client reads the signing key from the `ANTHROPIC_WEBHOOK_SIGNING_KEY` environment variable. Give the method the decoded raw body and the request headers, then inspect `event.data.type`. A self-hosted sandbox worker, which executes the agent's tools on your own infrastructure, needs to wake only for `"session.status_run_started"`, so the handler ignores every other type:

```python
async def handle(raw: bytes, headers: dict[str, str]) -> dict:
    event = client.beta.webhooks.unwrap(raw.decode(), headers=headers)
    if event.data.type != "session.status_run_started":
        return {"status": "ignored"}
    asyncio.create_task(drain())
    return {"status": "accepted"}
```

Here `drain()` is your own coroutine that polls the work queue until it is empty.